The Feedback clause of the Official MCP Registry Terms of Service places users under no obligation to offer feedback or suggestions. If a user does offer them, about either the Registry or the Model Context Protocol (MCP), the Registry's operators may use that information without obligation to the user. The same permission extends to others whom the operators allow. The clause applies to all users of the Registry, a repository of community-developed MCP servers that is currently in preview.